Business+ is one of the Zoom API rate-limit tiers listed, alongside Free and Pro, in the Zoom plugin's rate-limits reference in Anthropic's knowledge-work-plugins repository. According to that reference, the tier includes four kinds of account: Business, Education, Enterprise and Partners. For the main REST API, its Light category allows 80/sec, compared with 30/sec on Pro.